# Glossary: the vocabulary of the `Workflow` tool

These terms come from Anthropic's Python orchestration mode example for the Claude API, which runs `claude-opus-5-6` at `xhigh` effort. Orchestration mode is a session-level switch that the application builds from mid-conversation system messages, whose support varies by model and platform. `Workflow` is the custom tool that splits a large task into independent subtasks and runs them as parallel agents.

**Opt-in.** The baseline rule for `Workflow`. The tool may be used when the user explicitly asks for a workflow, or when a system message confirms that orchestration mode is on.

**Standing consent.** The opt-in as it exists while the mode is on. It carries across turns until a later system message says the mode is off, and the baseline rule then returns.

**Hybrid.** The approach that the tool description calls "a useful default". The main agent scouts inline to discover the work-list and afterwards fans out over it.

**Adversarial verification.** A second wave of agents that checks the first wave's findings against their source material.

**Completeness critic.** A single agent that hunts for whatever the other agents missed.

**Multiphase sequencing.** Understand, design, implement and review, each issued as its own workflow call, with results read between phases.

**Finding.** One item in the `findings` array that a subagent sends through the `report_findings` tool. It has three mandatory fields: `claim`, a one-sentence statement; `evidence`, the file, line or command output that verified it; and `severity`.

**Fan-out.** The act of launching the subagents. One request can spawn many subagent conversations and multiply token usage, so the mode should be kept for work that justifies the cost.